The solo / small-firm branch of `cold-start-interview`, the setup skill in Anthropic's product-legal plugin (anthropics/claude-for-legal), applies to users with no hierarchy above them. Claude is told to skip escalation-chain questions. In place of "who approves above your threshold," it asks "when do you call in outside counsel or a colleague for a second opinion." The escalation matrix in the practice profile maps to consult rather than route for approval, and the "GC asks in every review" question, about the general counsel, becomes "what do you always double-check before shipping."